**Q: Asn-Gly is the worst motif for deamidation, yes? And what's the equivalent for isomerisation?**

Yes. Asn-Gly is by far the most labile deamidation motif, and Asp-Gly is the most labile isomerisation motif. That ranking, given in the thresholds reference of Anthropic's binder-gauntlet skill, rests on antibody forced-degradation data. One study is Lu et al. (mAbs 2019), which tested 131 antibodies carrying clinical-stage variable regions at low and high pH, and the other is Sydow et al. (PLoS One 2014). The motif alone doesn't fix the rate, which depends on local flexibility and exposure.